# How the CopilotKit finance assistant connects Claude Managed Agents to AG-UI

The `managed-agents/copilot-kit-ag-ui` project in the anthropics/claude-quickstarts repository is a chat app in which a Claude Managed Agent serves as a personal finance assistant. Claude Managed Agents are agents that Anthropic runs, with server-side sessions, sandboxed tools and an event stream that an application consumes. In this quickstart Anthropic hosts the agent loop and its container, and CopilotKit renders the chat.

Between those two sides sits a translation layer. Managed Agents organizes a conversation as a session, while AG-UI organizes it as a thread. The quickstart does not write that translation itself. It uses an upstream package published on npm, `@ag-ui/claude-managed-agents`, to convert between Managed Agents and AG-UI.

The central rule of the package is a one-to-one pairing: every managed session corresponds to a single AG-UI thread. That pairing is why follow-up questions work in the finance assistant. A user can ask "If I invest $500/month at a 7% annual return, what will I have in 20 years?" and then continue in the same chat thread, and the agent remembers the earlier exchange because the thread maps to one managed session.

Four further responsibilities belong to `@ag-ui/claude-managed-agents`: token streaming, tool activity, interrupts and turn time caps. Token streaming is visible to the user, since replies in the finance assistant arrive token by token. A time cap matters because one agent turn can last minutes while the agent runs bash and web searches in its workspace; the quickstart's server limits each turn to 5 minutes.